An analyst at a regional hotel group is asked whether unpaid traffic is rising or falling, and the answer is spread over Google, Bing and a keyword tool. A skill devoted to one data source would show only part of it. In the Windsor.ai for Organic Traffic plugin for Claude, the `organic-traffic-insights` skill works across sources. It reports, ranks, compares and trends organic search and website traffic through Windsor.ai, drawing on sources that include Google Search Console, Google Analytics 4 (GA4), Google Business Profile, Bing Webmaster Tools, PageSpeed Insights and Semrush. Her request is a trend question that spans Search Console, Bing Webmaster Tools and Semrush, and trending is one of the four things this skill does, alongside reporting, ranking and comparing.